**I've built a few agents before, and I'm looking at the Observability Agent in claude-cookbooks. My understanding is that Docker is somewhere on the path to GitHub. Have I got that right?**

Yes. In the Observability Agent, a Claude Agent SDK recipe in Anthropic's claude-cookbooks repository, Docker appears on the route to GitHub in both of its diagrams. The architecture diagram shows the GitHub MCP Server leading to a Docker container, and the container in turn leading to the GitHub API:

```
GitHub --> Docker[Docker Container]
Docker --> API[GitHub API]
```

Here `GitHub` is the diagram's identifier for the GitHub MCP Server. The communication flow diagram agrees from the agent's side: the agent's first message to the MCP server is labeled "Connect via Docker".